**Q: Prospects rarely say what they mean. How did Claude handle that for Attention, and did the engineers need a different setup for every sales task?**

According to Anthropic's case study on Attention, which integrated Claude Haiku, Sonnet and Opus into its sales platform, Claude consistently outperformed alternatives in understanding intent. The example given is subtext: a prospect who says "we're evaluating options" means something different from one who says "we're not in a position to move forward this quarter."

Separate setups weren't needed. A system prompt is the set of instructions a developer gives the model, and the case study says Claude followed complex system prompts precisely. That let Attention's engineering team support a wide variety of sales tasks without building a separate pipeline for each one.